**If Claude can only `navigate` to two sites, how could the browser ever contact a third?**

Through anything that isn't a `navigate` call. The URL policy in the SDK browser toolset (beta, Python and TypeScript) is the function you pass as `url_policy` (TypeScript: `urlPolicy`), and it sees only the URL that Claude gives to `navigate`. Once an allowed page loads, several routes lead to hosts that the policy would have refused:

- an image or a script on the page
- a redirect
- a link that Claude clicks
- a form that Claude submits

Block those hosts with egress rules, meaning limits on outbound connections that the browser container's network enforces. A driver with request interception can additionally check such requests in its request hook, though that hook doesn't see every request.